A small agency has three requests in one week. A teacher wants students shown without their backgrounds on a shared scene, a sales team wants branded video tiles, and a consultant wants a name tag over her own video.

The Zoom Apps SDK Layers API covers all three, because it has four modes:

- **Team** uses the `immersive` view with the `person` cutout. It is a canvas of background-removed participants for a podcast, talk show or classroom.
- **Presentation** uses the `immersive` view with the `rectangle` cutout. It shows full-width participant video tiles for presentations and branded meetings.
- **Camera** is an overlay on the user's own camera feed, made with off-screen rendering (OSR), for branding, name tags and effects.
- **Controller** is a sidebar app that coordinates the Layers modes.

The teacher needs Team, the sales team Presentation and the consultant Camera. Each project also needs Controller, which is required for all the other modes.